The agent behind a car-rental firm's fleet notes uses its own toolset and also a connected MCP server. The Ruby monitor watches for approval requests on the first kind of call only, and runs stall whenever the second kind needs a decision.

In Claude Managed Agents, both `agent.tool_use` and `agent.mcp_tool_use` events can be paused for approval. The signal is identical on each: `event.evaluated_permission == :ask`. A pause happens when the permission policy is `always_ask`, or when the policy is `auto` and it made no determination. A single branch in the Anthropic Ruby SDK covers both event types:

```ruby
stream = client.beta.sessions.events.stream_events(session.id)

stream.each do |event|
  case event.type
  in :"agent.tool_use" | :"agent.mcp_tool_use"
    if event.evaluated_permission == :ask
      # send a user.tool_confirmation event for event.id
    end
  else
    # other event types
  end
end
```

When nobody is watching the run, the paused call should be denied.